To have Claude Tag send a Bundle's stored secret both to a domain and to the hosts under it, list two entries, because the wildcard form leaves out the bare domain:

```json
"allowed_hosts": ["example.com", "*.example.com"]
```

Entries are plain hostnames or `*.` plus a domain, and the list must hold at least 1 and at most 100 of them. This list is the `allowed_hosts` field of the Claude API's beta Create Bundle Credential endpoint.